What decides the API version of a Claude API request sent from the Anthropic Ruby SDK? The major version of the installed gem does. Each request needs an API version, and the SDK uses whichever one was current at the release of its major version. A major upgrade is the way to move forward. An application on a release before 2.0.0 upgrades to 2.0.0, the first Ruby SDK version on `2026-10-21`, to use that API version.